**Q: Two legacy services, one on Claude Sonnet 4.5 and one on Claude Opus 4.5. The Sonnet one fails on every request now. What's the status of these models?**

On Anthropic-operated platforms, Claude Sonnet 4.5 is retired, and all requests to a retired model fail. Claude Opus 4.5 is deprecated on those same platforms. Partner-operated platforms set their own retirement schedules, so the status there can differ.

One migration trap deserves attention. If either service uses a prefill, meaning an `assistant` message that you wrote as the last item in `messages`, it needs more than a new model ID. The recommended replacements for both models don't accept a prefill, so the Claude Messages API request has to end with a `user` message instead.